Ongoing integration investments stay in EBITDA as costs and receive no add-back, even though they relate to an acquisition. What does qualify are transaction fees and integration costs, provided that each type is documented with its specific amount and every adjustment cites where the figure came from. This treatment of acquisition-related costs is prescribed by the datapack-builder skill, which Anthropic includes in the investment-banking plugin of its financial-services GitHub repository.